# Timeline: four Claude Code releases, 2.1.169 to 2.1.175

Claude Code is Anthropic's agentic coding tool for the terminal and IDE. The entries below follow one notable change in each of four releases, oldest first.

**2.1.169: moving a session.** The `/cd` slash command arrived. It moves a session to a new working directory, and it does so without breaking the prompt cache mid-session.

**2.1.170: a new model.** This release introduced Claude Fable 5. Anthropic's announcement called it "a Mythos-class model that we’ve made safe for general use" and claimed that "Fable’s capabilities exceed those of any model we’ve ever made generally available." Users were told to update to version 2.1.170 for access.

**2.1.172: nested delegation.** Sub-agents, the agents that a session spawns to carry out work, became able to spawn sub-agents of their own. The nesting goes up to 5 levels deep.

**2.1.175: a firmer allowlist.** A managed setting named `enforceAvailableModels` was added. With it enabled, the `availableModels` allowlist reaches the Default model too. Should the Default resolve to a model that is not allowed, Claude Code uses the first allowed model in its place. Enabling the setting also means that a managed `availableModels` list can no longer be widened by user settings or project settings.